**A client fix that ships later than the server**

A bookkeeping firm's desktop app shows an agent reconciling ledgers, and the agent can go a quarter of an hour without reporting anything. The app ships quarterly, but the server move from self-hosted Claude Managed Agents 0.16.0 to 0.20.0 is next week.

Releases after 0.16.0 began closing an event stream once 10 minutes pass without an event. No error reaches the client, and the turn might still be running. The lasting fix belongs in the app, which must reconnect and list past events to catch up.

For the weeks before that build reaches users, the operator should raise `limits.event_stream_idle_timeout`, the setting that controls how long a quiet stream stays open. This stopgap applies to upgrades from 0.16.0 or earlier and is needed until the clients handle reconnection.